An Etsy seller deciding whether to raise prices, or asking what a price increase brings, can get two results from one skill: the effect of a higher or lower price on profit per sale, and how many fewer sales would still earn the same amount. The skill that provides them is price-change-check, found in the Claude marketplace plugin Sale & Profit Check for Etsy.